A business analyst has cloned Anthropic's example repository on a Friday afternoon and wants to see an agent turn a spreadsheet export into a report before deciding whether to learn more. She does not know which file to open first.

The `managed_agents` directory of the GitHub repository anthropics/claude-cookbooks contains tutorials for Claude Managed Agents, Anthropic's hosted runtime for stateful, tool-using agents. Its starting instructions have three steps:

1. Set `ANTHROPIC_API_KEY` in your environment.
2. Open `data_analyst_agent.ipynb` in Jupyter.
3. Run the cells top to bottom.

That notebook matches her goal. It builds an analyst that turns a CSV into a narrative HTML report using pandas and plotly. Along the way she configures an environment and an agent, mounts a dataset, streams the run, and retrieves the generated artifacts.